Cookie-cutter pages with no context-specific character are what users mean by the "AI slop" aesthetic. Typical signs are cliched color schemes, particularly purple gradients on white or dark backgrounds; predictable layouts and component patterns; and overused type such as Inter, Roboto, Arial, or system fonts. Claude Sonnet 5 can be told never to use these and to favor unique fonts, cohesive colors and themes, and animations for effects and micro-interactions. That directive fits in a short system-prompt block tagged `<frontend_aesthetics>`.